**Briefing: the Socialinsider plugin for Claude**

Socialinsider is a social media analytics plugin listed in the Claude marketplace, at claude.com/marketplace/plugins/socialinsider. Its listing names six platforms that the analytics cover: Instagram, Facebook, TikTok, YouTube, LinkedIn and X.

The listing describes work in two stages, with data retrieval first and analysis second.

In the first stage, the plugin pulls data from the user's own Socialinsider account. Three kinds of data are named: engagement, reach and follower data. The listing describes this data as live.

The second stage belongs to Claude. Once the figures have been pulled, the listing says that the user can have Claude carry out three kinds of task:

- Claude can audit social media profiles.
- Claude can benchmark competitors.
- Claude can recap campaigns.

The listing puts the whole sequence in one sentence: "Pull live engagement, reach and follower data from your Socialinsider account, then have Claude audit profiles, benchmark competitors and recap campaigns." The word "then" marks the division of labor. The Socialinsider account supplies the social media numbers, and Claude performs the audits, benchmarks and recaps that the user asks for.